# Code review: a computer use entry for a desktop without zoom

A pull request adds the Claude API computer use toolset, `computer_toolset_20260801`, to an agent whose executor can't yet produce zoomed images. The submitted `tools` entry reads:

```json
{
  "type": "computer_toolset_20260801",
  "name": "computer",
  "display_width_px": 1024,
  "display_height_px": 768,
  "enable_zoom": false
}
```

**Blocking: four of these fields come from earlier tool versions.** The API answers with `invalid_request_error` if the entry includes `name`, `display_width_px`, `display_height_px` or `enable_zoom`, and `display_number` would fail the same way. Names of the member tools (the toolset's individual actions) are set by the toolset version. Display dimensions have no role, because coordinates always refer to the pixels of the screenshots that the executor returns.

**Blocking: simply deleting `enable_zoom` leaves zoom switched on.** All 17 members have `enabled` set to `true` by default, and `zoom` is no exception. Claude could then send a `zoom` call with input like `{"region": [100, 200, 400, 350]}`, expecting that region at full resolution. Withhold the member in `configs`, which is keyed by member name.

**Suggested replacement,** which also places a prompt caching breakpoint at the toolset definition:

```json
{
  "type": "computer_toolset_20260801",
  "configs": {
    "zoom": { "enabled": false }
  },
  "cache_control": { "type": "ephemeral" }
}
```

**Note on `configs`:** there is no need to list the other members, as omitted ones retain their defaults. The second per-member setting, `defer_loading`, is for tool search and defaults to `false`.

**Executor check:** confirm that the `key` handler honors `repeat`. An input of `{"text": "Tab", "repeat": 4}` must press Tab four times.